**The Denodo MCP Connector: What It Links and What It Offers**

The Denodo MCP Connector is an extension listed in the Claude marketplace. Its purpose, as the listing states it, is to "Connect Claude Desktop to a Denodo Virtual DataPort database via MCP." MCP stands for Model Context Protocol. With the extension in place, the listing says, AI-powered querying of Denodo Virtual DataPort databases becomes possible.

Three pieces are involved. Claude Desktop is the application on the user's side. The Denodo MCP Server is the component that the extension connects to. The Virtual DataPort database is what gets queried. The server must already be running and accessible, and it must be v9, build 20260317 or later. An earlier build falls outside the stated requirement.

The connector's listing shows six entries under Tools. Five have fixed names, and the sixth is a naming pattern:

```
get_database_schema
get_view_names
get_view_schema
run_vql_query
validate_vql_query
<database_name>_query_<tagged_view_name>
```

Three of the fixed names begin with `get_` and refer to the database schema, the view names and a view's schema. The other two fixed names refer to VQL queries, with one for running a query and one for validating it. The final entry has two placeholders, a database name and a tagged view name, which are joined by `_query_` to form the tool's name.